The `web_tools` settings offer two ways to turn on web search and fetching for a self-hosted Claude Managed Agents server. One is explicit, in the YAML settings file:

```yaml
web_tools:
  enabled: true
```

The other is adding any of `web_tools.allowed_domains`, `web_tools.blocked_domains` or `web_tools.max_content_tokens`, each of which also turns the tools on. Whichever edit you make has to be applied. In both cases, search queries and URLs can carry session text to the search service and to the sites that are fetched.